Thousands of stock photo captions pass through a keyword tagging service each night, and the developer wants each Claude Opus 5 call to use fewer tokens. Switching thinking off looks like the obvious saving.

Lowering effort is the better control. The effort parameter governs how much Claude Opus 5 thinks, and for most tasks thinking enabled at `low` effort performs better than thinking disabled at similar cost. So the developer leaves thinking at its default, which is on, sets effort to `low`, and confirms on the service's own evals that quality holds.

This choice also addresses two glitches. With thinking disabled, Claude Opus 5 occasionally writes a tool call as plain text instead of a structured `tool_use` block, and it can emit `<thinking>` or other internal XML tags into visible output. Keeping thinking enabled is the primary mitigation for both.